**HTTP, WebSockets and other network protocols in MCP**

HTTP and WebSockets are two of the communication methods over which a Model Context Protocol (MCP) client and MCP server can connect, and various other network protocols work as well. They are alternatives to standard input/output, which the most common, same-machine setup uses. As an example, the MCP client inside your application's server can talk both ways over WebSockets with an MCP server for GitHub.